A junior analyst at a mutual fund sees a 24.4% margin in an AI-written report and wants to know which two numbers produced it. Reports made with the earnings-preview-single skill, part of the partner-built S&P Global plugin in Anthropic's financial-services GitHub repository, answer this in their appendix. For calculated values such as margins, growth rates, P/E, returns and y/y changes, the skill requires the full formula, and every component must be an `<a href="#ref-N">` link to the appendix row holding that raw data point:

```html
Gross Margin = <a href='#ref-5'>Gross Profit $37.2B</a> / <a href='#ref-1'>Revenue $152.3B</a> = 24.4%. Source: S&P Capital IQ (calculated)
```

Formulas written with plain-text numbers are forbidden. The reason is traceability: the analyst must be able to click from the margin to gross profit and to revenue separately.